On a Monday morning, Grace, a product owner for a payroll tool, notices that 09:00 traffic is far above 08:00 and asks whether something is wrong. Later she also asks when a slowdown began.

These questions need different baselines, according to the `incident-investigate` checklist in Anthropic's claude-tag-oncall plugin, which says to pick the control, the comparison data, that matches the question.

For "is this level unusual?", compare with the same hour on previous same-weekdays. Traffic has a daily and weekly shape, so 09:00 Monday vs 08:00 Monday proves nothing. Grace's first question calls for 09:00 on earlier Mondays.

For "when did it start?", the minutes just before onset are the right control, because that is where the step shows. Her second question is answered from the stretch of data immediately preceding the slowdown.